**Handover notes: inheriting a Claude Managed Agents integration**

To whoever picks up the release-notes bot next week: here is the background that the repository doesn't spell out.

*What it is.* The bot is one agent in Claude Managed Agents, meaning a versioned configuration of model, system prompt and tools. Each run starts a session that references the agent by ID.

*Where it runs.* We call the Managed Agents API on the Claude API. The same API is available on three other platforms, namely Amazon Bedrock, Claude Platform on AWS, and Claude Models on Google Cloud (Anthropic managed). All four carry it in Beta.

*The open question about moving.* Platform engineering has asked whether the bot could sit with our other cloud services. If the destination is AWS, ask which option they mean, because Amazon Bedrock and Claude Platform on AWS are separate choices, each in Beta, and some agent setup behavior is different on Bedrock. If it is Google Cloud, the route is Claude Models on Google Cloud (Anthropic managed), also Beta.

*The chore you now own.* Old transcripts don't go away unprompted. A session is a stateful resource, so its transcript is retained until we delete it. I clear out finished ones on Fridays.

*If someone asks about data handling.* The Managed Agents status covers these endpoints:

- `/v1/agents`
- `/v1/sessions`
- `/v1/environments`

They are not eligible for HIPAA. They are not eligible for zero data retention (ZDR) either, apart from self-hosted Managed Agents under Legacy ZDR. Our deployment isn't self-hosted, so that exception doesn't describe us.